**Our router has run on Claude Haiku 5.5 since we had only a few categories. The product has grown a lot. What signs tell me we should move up a model?**

Look for any of three conditions, each of which can justify routing tickets with the larger Sonnet model instead of Claude Haiku 5.5 (`claude-haiku-5-5`):

1. Choosing the right label takes deep subject matter expertise.
2. The list of intent categories, meaning the labels Claude picks from, has become large.
3. Reaching a classification involves complex reasoning.

A growing product often shows up as the second condition. More tickets per day isn't on the list: Haiku 5.5 at `low` effort already suits simple, high-volume classification. The move is optional, and it remains a trade-off among cost, accuracy, and response time.